**Q: Halfway through a latency session, I was offered `/claude-api preserved-thinking-migration`. Do I have to stop and open a fresh session for that?**

No. Say yes and the migration continues in the session you already have open.

The offer appears for a specific reason: while reading your Claude API loop, `/claude-api latency-optimize` found code that changes earlier messages, `system` or `tools` from one call to the next, by editing, trimming or reordering them. It points to the location and suggests `/claude-api preserved-thinking-migration` a single time. Had the loop left those three parts alone, the workflow would have reported that and made no such offer.